A gardening-advice app wants to try Claude Sonnet 5.6 in place of Claude Haiku 5.5 for diagnosing plant problems. Its Messages API code tidies the conversation history between turns, requires one particular plant-database function to be called, and skips reasoning altogether. The developer assumes that swapping `claude-haiku-5-5` for `claude-sonnet-5-6` is the whole job.

The swap is only the first step. From Claude Haiku 5.5, the biggest changes are that thinking can't be disabled on Claude Sonnet 5.6 and that forced tool use and edits to earlier turns return errors. The developer therefore omits `thinking` or sets its type to `"adaptive"`, and can set `output_config.effort` to `"low"` to minimize thinking. Tool choice becomes `auto` or `none`. Whenever thinking blocks are sent back, the content before them is left unchanged.

The app's running costs need a fresh estimate, because the price per token is higher than on Claude Haiku 5.5.